Any MCP server in the matching category works with the Customer Support plugin from `anthropics/knowledge-work-plugins`, even though its `.mcp.json` file comes with specific MCP servers pre-configured. The reason lies in how workflows are written. They refer to a kind of tool (a support platform, a CRM, a chat tool and so on) and not to one particular product. The plugin's `CONNECTORS.md` file gives this design a name when it says that plugins are "tool-agnostic."